**Our in-house proxy goes completely quiet while it waits on the model provider. No pings at all. When does Claude Desktop time out?**

With no keep-alive pings (SSE `ping` events or `:` comment lines) from the LLM gateway, each attempt in Claude Desktop on third-party (3P) fails a minute or so after `inferenceStreamIdleTimeoutSec` seconds of silence. At the default of 300 seconds, that is roughly six minutes per attempt.

A separate ceiling covers the case where the proxy never returns response headers: such an attempt fails after 15 minutes at most. Pings change the timing, because while they arrive, sessions wait at least about five minutes and then the configured number of seconds more. The key applies to the gateway provider only.